**One of my skills contains another skill in a subfolder. Since the inner one has its own entry on my MCP server, I can leave its files out of the outer entry, right?**

That would make the outer entry incomplete. The Model Context Protocol (MCP) Skills Extension proposal (SEP-2640, Final status, created 2026-04-23) requires a skill's `resources` array, its list of files with digests and sizes, to be complete, and completeness extends to nested skills. From the enclosing Agent Skill's point of view, the nested skill's files are supporting files, so they are listed there too.

The same file may therefore appear in both entries. As a result, any change to the nested skill is also a change to the enclosing skill's set, which is the unit that hosts verify and user approvals bind to.